Research that involves legal documents can move faster when Claude condenses those documents and draws out their key information. A developer building a tool for this purpose can follow one of Anthropic's five production guides to common Claude use cases. The relevant one is the legal summarization guide on Claude Platform, published at https://platform.claude.com/docs/en/about-claude/use-case-guides/legal-summarization.